**`MCP_DISCOVERY_CACHE_STRIKES` in Claude Code**

`MCP_DISCOVERY_CACHE_STRIKES` sets how many background refreshes in a row can fail before Claude Code discards an MCP (Model Context Protocol) discovery-cache entry and connects the server at the next start instead. Those refreshes happen at a start where the entry is older than `MCP_DISCOVERY_CACHE_TTL_S`. The default is 1, and the variable requires Claude Code v2.1.238 or later. A higher number suits a network connection that drops occasionally.

```bash
export MCP_DISCOVERY_CACHE_STRIKES=3
claude
```